**Path B's save-as-new sequence**

Path B of the `rfq-to-quote` skill, in Anthropic's Claude for Manufacturing plugin, adapts a different part's Fusion model to a customer's drawing by working on a copy. The skill directs Claude to save the prior model as a new document with this name:

```
<inquiry>_L<line>_<part>_R<rev>
```

Claude must confirm that this document is the active one before the first write. An integrity check follows, in which the copy has to list exactly what the prior model held. Next come applying the parameters, verifying the regeneration, reading back, and a second integrity check. The last step confirms that the prior model's version did not move.